**Q: Minimum TypeScript SDK versions for agent skills, MCP helpers and file-based memory tools?**

Three releases of the Anthropic TypeScript SDK are involved. Support for agent skills was added in version 0.67.0 on 2025-10-16. Helper functions for the MCP (Model Context Protocol) SDK were added in version 0.72.0 on 2026-01-29. Filesystem memory tools arrived last, in version 0.79.0 on 2026-03-16.

Version 0.79.0 carried one more change: it made the thinking display setting generally available. An agent project that relies on agent skills, the MCP SDK helpers and filesystem memory tools together should treat 0.79.0 as the earliest release that covers all three.